`nested: bypass` is a setting on a rule in a Claude Approvals policy file (`.claude/approvals.yml`). It takes effect when the rule has a `verdict` and applies to a changed file, which means that the rule matches the file, its `mode` is `enforce`, and its `if` condition is true or absent. The rule then bypasses two groups of rules: the `overwrite` rules in its own policy file, and all rules in the policy files below that one.